When an owner says "how's marketing doing," "give me my Monday growth brief," or "set up a weekly marketing update," the question is about growth, not about covering bills. Anthropic's Small Business plugin has a skill written for that kind of request, called `marketing-monday`. Besides producing the growth briefing, it is instructed to propose running every week, to make that offer only once, and to create the weekly schedule only after the owner agrees.